Claude Fable 5 does its most distinctive work on end-to-end jobs that would occupy a person for hours, days, or weeks. It takes on problems that earlier models found too complex, too long-running, or too ambiguous. Straightforward tasks are handled reliably as well, but an evaluation made up only of simple workloads tends to undersell the range of what Claude Fable 5 can do. The teams seeing the best outcomes point it at the hardest problems they have not yet solved.